Removing someone from a workspace with the Claude API requires two identifiers: the ID of the Workspace and the ID of the User. These travel as string values in the URL path. The Workspace's ID goes in the path parameter `workspace_id`, and the User's ID goes in `user_id`. Together they complete the route `/v1/organizations/workspaces/{workspace_id}/members/{user_id}`, which belongs to the Delete Workspace Member endpoint and is called with `DELETE`.